**Name folding at sec-default's `tool.register` hook**

Claude Code's sec-default mod compares names at `tool.register` in folded form, as a model reads them. Every character outside letters, digits, `-` and `_` becomes `_`; the result is lower-cased; and every run of `-` and `_` becomes one `_`. A plugin the organization seats counts under its name both composed and decomposed, since the engine spells its tools from the manifest's own form. The mod refuses a `user`-tier plugin named as the server in any case or with other separators, one whose name and tool together spell it, and one whose tool's own name folds to nothing.